Consider an agent that pulls a 3 MiB export from an internal service through a Model Context Protocol (MCP) tool, gets no error, and then overlooks records that were in the export. On a self-hosted Claude Managed Agents server this outcome is possible even though 3 MiB fits within the 8 MiB that the server can store. The model may have been given only some of the output, which is the effect of result shortening on long MCP tool results.